**Fetch Lists One Page at a Time (MCP Inspector)**

**Fetch Lists One Page at a Time** is a Server Settings option in the MCP Inspector web client that governs paginated list results. Off, the Inspector auto-aggregates results across pages when it connects. On, each list loads only page 1 and offers a **Load next page** control with an *N pages loaded* status. The fixture `test-servers/configs/pagination-http.json` reproduces the behavior, paginating 12 tools, resources and prompts into three pages each.